**Giving a Claude Code scheduled task an existing artifact**

A Claude Code cloud scheduled task, a saved prompt with repositories and connectors that runs automatically, can keep an artifact page current. To set this up, give the task an artifact that you have already published. When a run doesn't update the artifact, open that run from the task's detail page. There you can answer a waiting permission prompt or see what Claude couldn't change. Cloud scheduled tasks were formerly named routines and are in research preview.